An engineer at a legal research startup shuffles all passages from all contracts into one queue, then asks Claude to describe each passage against its full contract. He wants each contract to be reused between requests as often as possible. The order of work matters for that.

The Claude Cookbook guide "Enhancing RAG with Contextual Retrieval" (September 13, 2024) processes chunks document by document to maximize prompt cache hits. The first chunk writes the full document to the cache, and later chunks of that document read it back. The cache in that guide lasts 5 minutes. Its Python `ContextualVectorDB.load_data` loops over documents first and over each document's chunks second:

```python
for doc in dataset:
    for chunk in doc["chunks"]:
        futures.append(executor.submit(process_chunk, doc, chunk))
```

Here `executor` is a `ThreadPoolExecutor`, and `process_chunk` generates one chunk's context. He should drop the shuffle and group passages by contract.